**Comparing ways to make time matter to an agent team**

Judging whether time cues help a Claude agent team calls for a baseline and alternatives. A baseline run shows agents no time information. One alternative lets them see `[elapsed 252s]` and adds a time-matters sentence to the task prompt and helper briefs. Another leaves the prompts untouched and extends the line to `[elapsed 252s / 600s]`. These setups (no clock, clock with latency pressure, clock with a latency budget) are the three arms offered by the Claude Cookbook's Python recipe "Multi-agent teams under latency pressure and budgets".